A job that mentions Slack, Linear or GitHub needs two things in Claude Managed Agents: a connection to the service and something to authenticate with. The authentication piece, such as a Linear API token, is handed over when the session is set up and not while the agent config is drafted. Identifying it early keeps that step from being a surprise. The connection piece, one for each third-party service that the job names, is an MCP server, and each such server brings its own credential requirement.